**Just created a scheduled Claude Managed Agents deployment. Do I really have to wait for the schedule to fire to know it works? And where's the output?**

You can trigger it by hand right away, and that manual run serves as the smoke test:

```
POST /v1/deployments/{id}/run
```

To find results, fetch the latest `deployment_runs` entry and read its `session_id`, which identifies the session (the individual agent run). That ID completes the Console URL, `https://platform.claude.com/workspaces/default/agents/sessions/{session_id}`, where `default` is replaced by your workspace slug. It also scopes the artifact listing; in the Python SDK, that call is `files.list(scope_id=session_id)`. Deployments are newer than other Managed Agents features, so check that your SDK has `client.beta.deployment_runs`.